Priya manages a Kubernetes cluster where Claude Code sessions already run on self-hosted runners. She is adding a component that attaches saved credentials to the sessions' outgoing requests, and to save capacity she plans to put it in the same pod as one of the runners.

That layout doesn't meet the requirement. The component is the self-hosted Agent Proxy, in public beta and dependent on Claude Tag. A self-hosted environment has three parts: the environment, the runners, and the sessions. The proxy is a fourth part, and it needs a machine or a Kubernetes pod of its own in her network, separate from every runner.

Priya should give the proxy a dedicated pod, or a dedicated machine, that hosts no runner. She should then limit each runner's egress rule to the proxy, since a session can reach whatever that rule allows.